`SplitScore`, a type in version 2 of the hillclimb state schema used by the Claude API skill's eval reports, has five fields:

```ts
{
  score:  number,
  ci_lo?: number,
  ci_hi?: number,
  n?:     number,
  significant?: boolean,
}
```

Only `score` is written without the `?` marker. The confidence interval bounds `ci_lo` and `ci_hi`, the count `n` and the `significant` flag can all be left out. The flag compares the score with the baseline variant.